A newly launched Claude model may have no typed `Model.*` constant in the Anthropic Java SDK yet, because those constants trail model releases. Java code does not need to wait for one. Passing the model id as a string covers all ids, and the method that accepts it is the `.model(String)` overload of the `MessageCreateParams` builder, shown here selecting Claude Opus 5.6:

```java
MessageCreateParams params = MessageCreateParams.builder()
    .model("claude-opus-5-6")
    .maxTokens(16000L)
    .addUserMessage("What is 27 * 453?")
    .build();
```